A C# help-desk tool builds `new AnthropicAwsClient()` without trouble, but its first message to Claude comes back with status 403. The developer guesses that an environment variable never got set and starts rereading the deployment file for gaps.

On Claude Platform on AWS, a 403 means the request reached the server. An absent region or `workspace_id` would have thrown earlier, when the SDK client was constructed, and nothing would have been sent. A missing value is therefore the wrong lead.

Two causes deserve a check. One is a `workspace_id` that is present but wrong, since this value routes requests to your Claude workspace. Compare `ANTHROPIC_AWS_WORKSPACE_ID` against the intended workspace, in case it was copied from another project. The other is a missing IAM action on the principal, which is the AWS identity making the call. Review that identity's IAM permissions and add the action it lacks.